# Troubleshooting: Claude Tag isn't using Jira or Confluence

This entry covers the Claude Tag **Jira & Confluence** connector, which calls the Jira and Confluence HTTP APIs on an Atlassian Cloud site with a dedicated Atlassian account's API token.

**The thread started before the connector was added.** Threads created afterward get the connector automatically. An existing thread doesn't pick it up on its own, so ask Claude to use the service by name, saying "Jira" or "Confluence" in your request.

**You aren't sure the connection works at all.** Isolate it. In a channel where the connector is on, open a new thread and ask Claude for exactly one Jira issue or Confluence page, given by key or URL. Testing in a new thread takes the thread's age out of the question.

**The token doesn't suit this entry.** The **Jira & Confluence** entry needs an API token created without scopes. Atlassian accepts scoped tokens, including service account tokens, only at its `api.atlassian.com` gateway, so an organization that requires scopes connects through the gateway with a custom connector instead. Atlassian tokens also expire, after one year at most.

**The instance is self-hosted.** Atlassian Data Center falls outside the **Jira & Confluence** entry because it authenticates with a personal access token sent as a Bearer header. For this and other setups the entry doesn't cover, add a custom connector. For Data Center, choose the **Bearer** credential type and list the instance's hostname under **Allowed websites**. In an Anthropic-hosted environment, that instance has to be reachable from the public internet.